Two minutes or fifteen is the choice a user faces when setting up privacy-legal, a plugin in anthropics/claude-for-legal. The shorter option records role, primary jurisdictions and whether the user is processor, controller or both in a data processing agreement (DPA), and leaves sensible defaults elsewhere. The longer one also gathers DPA playbook positions on both the processor and controller side, the full regulatory footprint, processing-activity seeds and a template structure drawn from a reference privacy impact assessment. Choosing the short route is not final, since running `/cold-start-interview --full` upgrades it at any time. Both are paths of the plugin's cold-start interview.